If the MCP server's owner or the authorization server's owner cannot vouch that the ports needed for grants are free of services trusting your network's requests, go no further, and look in your release archive's documentation for other protections. That confirmation comes before any host is allowed. The same two owners act first, preparing their servers to accept grants. An operator repeats this per MCP server when setting up workload authorization grants (beta) on a self-hosted Claude Managed Agents server.